Two weeks of comparing a frontier model's output with a human reviewer's is the test for whether AI alert triage should spread to another rule. The trial begins on a single noisy rule known to have a high false positive rate. With read-only data access, the model returns a structured disposition each time that rule fires. A tolerable agreement rate is the condition for moving on, one rule at a time instead of the entire queue at once. This practical tip comes from Anthropic's "Preparing your security program for AI-accelerated offense."